# How to handle repository errors in a Claude Tag update

An update in the beta Claude Tag organization API can add entries to `repositories` or `read_only_repositories`. A Bundle is the object that grants the access. When an added entry is rejected, the API answers with HTTP 400 and a `details` object. Read `error_code` first, then follow the matching step.

1. **`repository_not_available`.** An added entry names nothing available to the organization. Look at `repositories` in `BetaRepositoryNotAvailableErrorDetails`, which returns each such entry as you sent it and in your order.
2. **`repository_renamed`.** An added entry is a former name of an available repository. `BetaRepositoryRenamedErrorDetails` provides `current_names`, which maps the entry you sent to the repository's current entry, so you can substitute it.
3. **`repository_read_only`.** An added entry of `repositories` would raise read-only access that the Bundle grants, and the request left `read_only_repositories` out. `BetaRepositoryReadOnlyErrorDetails` lists the entries in a `repositories` array, as sent and in the order sent.
4. **`repository_writable`.** An added entry of `read_only_repositories` names a repository with write access from the Bundle, and the request left `repositories` out. `BetaRepositoryWritableErrorDetails` has the same `repositories` array.
5. **`repository_limit_exceeded`.** The addition would put the request or the Bundle over the limit. Check both counts, because `BetaRepositoryLimitExceededErrorDetails` holds only the code.

This function applies step 2 to the list of entries that you sent:

```python
def apply_renames(details, sent):
    if details["error_code"] != "repository_renamed":
        return sent
    names = details["current_names"]
    return [names.get(entry, entry) for entry in sent]
```